An IT director has run a small trial of an AI coding assistant with one team. His leadership asks whether any company has taken such a tool to thousands of engineers, and how many exactly.

At the time of its Claude Platform case study, Palo Alto Networks had onboarded 2,500 developers to Claude on Google Cloud and was ramping up to 3,500 in the coming months. The headline of the case study reads "3,500 developers onboarded and ramping up," while the list of results gives the split: 2,500 already onboarded, with 3,500 as the number the rollout was heading toward. When the director quotes the case study, 2,500 is the completed count at that point and 3,500 is the planned one. The rollout covered the cybersecurity company's global engineering organization.